**Q: So my code loads an extra plugin folder fine on my own laptop, but on the work machine the TypeScript Agent SDK gives me `reload_plugins add_plugins is disabled by managed settings (disableSideloadFlags)`. Did I get the path wrong?**

The message points to policy rather than your path. An administrator has switched on `disableSideloadFlags` in the managed settings that apply to Claude Code on that machine, and while it is on, a `reloadPlugins()` call that includes `addPlugins` rejects with that error. To load the folder, ask the administrator to remove the setting.

Your session still has the plugins it had before the call, but the new folder wasn't added. After the setting is gone, pass the folder in `addPlugins` again. The option itself requires Agent SDK v0.3.301 or later and Claude Code v2.1.301 or later.